A developer at a software vendor is rolling out an internal Claude assistant to three departments. She has nine packaged workflows in a flat list and wants a sensible way to decide which employee gets which.

Her workflows are Agent Skills, directories that contain a `SKILL.md` file and any bundled files. For enterprise deployments on Claude Platform, the recommended grouping is by organizational role, and a typical split matches her departments:

| Role | Skills in the bundle |
| --- | --- |
| Sales team | CRM operations, pipeline reporting, proposal generation |
| Engineering | Code review, deployment workflows, incident response |
| Finance | Report generation, data validation, audit preparation |

An account executive then works with the three sales Skills, while an on-call engineer gets incident response alongside code review and deployment. Each bundle holds only what that role uses in daily work, which keeps every user's active Skill set focused.